A site reliability engineer has just inherited a colleague's duties at a travel booking company. He knows that the team registered some of its own cloud buckets with its Claude organization, but nobody left a list, and he cares most about the latest one.

In the Claude API, a bucket registered from the organization's own cloud account is called External Storage. The beta reference offers two read endpoints:

```
GET /v1/organizations/external_storage
GET /v1/organizations/external_storage/{external_storage_id}
```

List External Storage, the first path, returns the organization's External Storage ordered newest first, so the most recent entry is at the top. Get External Storage, the second path, fetches one External Storage in the organization by its ID. He starts with the list and then requests the single item that he wants to examine.